`sandbox_egress_restricted` is an error code that the Claude API's beta Create Federation Issuer endpoint, `POST https://api.anthropic.com/v1/organizations/federation_issuers`, can return, and it arrives with HTTP status 403. That endpoint registers an OpenID Connect (OIDC) issuer that Anthropic will trust for workload identity federation in an organization. The code is one possible failure among others, because every method of the API can also return the general HTTP errors.